Which region does a Terraform-created workspace get on Claude Platform on AWS? It gets the `aws_region` of the Anthropic provider block (`platform = "aws"`) that creates it, so a block set to `us-west-2` produces a workspace in `us-west-2`. To work inside that workspace afterward, split the job in two. One configuration is applied to create it, and a second configuration's provider block receives the new workspace's ID. The resource that goes in the first configuration is `anthropic_workspace`.

```hcl
resource "anthropic_workspace" "research" {
  name = "research"
}
```